"Requires review" is a value of the Publishing setting in Claude Enterprise that puts an approval step in front of the organization library. Each skill or plugin a member submits, and each later version of it, waits for an Owner or anyone whose role has Libraries set to "Can manage" to approve it. No one can approve their own submission. At review, the approver chooses whether everyone or specific groups get it.